**An onboarding guide that cites older extension rules**

Amara writes the contributor handbook for a team that builds Model Context Protocol (MCP) extensions. Her draft, based on SEP-2133, says that an official extension can be changed by its maintainers at any time and needs a new identifier for every breaking change.

Those passages should now follow SEP-3392, "Extension Lifecycle", created on 2026-09-25 and Final. It replaces four parts of SEP-2133: the identifier rule and the steps for creation, iteration and promotion.

Amara rewrites the chapter around the new lifecycle. An extension starts as Experimental, may advance to Beta, and then becomes Stable or is promoted into the core specification. Beta entry and Stable entry each need an Extensions Track SEP, and promotion to core needs a Standards Track SEP. She keeps her reference to SEP-2133 for validating extension data, which implementations still MUST do.